Three times the tokens is the approximate price of padding a PDF instruction with background. A definition of the Portable Document Format, a justification for the chosen library and a note about pip installation come to roughly 150 tokens. A single line pointing Claude to pdfplumber, followed by this Python snippet, needs roughly 50:

```python
import pdfplumber

with pdfplumber.open("file.pdf") as pdf:
    text = pdf.pages[0].extract_text()
```

In an Agent Skill's "Extract PDF text" section, the 50-token form is the concise one to imitate, and the 150-token prose is the too verbose one to avoid.